**Changing `command` or `mode` on a Claude Code `command` source**

A `command` source is a Claude Code plugin source type whose command gets a once-per-session background run. When a marketplace maintainer changes its `command` or switches its `mode`, Claude Code does not run the new command until the user installs or updates the plugin again. After the user's copy of the marketplace picks up the edit, the once-per-session run stops for that user, and the tool's new output doesn't reach them in the meantime.